**"Installs code in a way the directory can’t check" in hooks, skills, and scripts**

**Installs code in a way the directory can’t check** is the finding that the Claude plugin directory's scan raises when a hook, a skill's `` !`…` `` line, or a script runs a package with only an exact version. Those places need a lockfile as well, and a script that starts a server counts as a script. For an organization with Verified status, the scan refuses a new plugin that has the problem and refuses an update that adds it. Whatever the live version already contains can remain unchanged.